Learning is a built-in output style in Claude Code, one of the instruction sets that shape every response in a session. In this style, Claude explains its choices and leaves small pieces of code for you to write yourself. It marks each spot with a `TODO(human)` comment in the file. Choose Learning when you want hands-on coding practice while the task still gets done.